Before Claude can answer tags in a Slack channel, it has to be added to that channel. A good starting point is a channel you already work in. Go to its message box and enter the invite command shown below, which brings Claude Tag, Claude as a Slack workspace member, into that channel:

```
/invite @Claude
```